**Choosing a named AWS profile in Claude Desktop on 3P**

*Got several AWS profiles. How do I tell Claude Desktop which one to use for Bedrock?*

Set the managed-configuration key `inferenceBedrockProfile`, which the app labels "AWS profile name." It is a string, supported since version 1.2581.0 of Claude Desktop on 3P, and it holds the name of the AWS named profile that supplies credentials for inference.

This key is consent-required. A value that you put in an MDM profile, the local configuration file or the Enterprise Admin Console takes effect with no approval. A value that a bootstrap server delivers applies only once the user approves it, unless machine-scoped device management set that server's address; the `trustBootstrapDelivery` key overrides that default.